# Worked example: a locked file and a damaged file

Suppose a developer has two PDFs that will not process normally. One, `encrypted.pdf`, needs a password that the developer knows. The other, `corrupted.pdf`, is damaged. The PDF skill's advanced reference (`skills/pdf/REFERENCE.md` in Anthropic's anthropics/skills repository on GitHub) supplies a recipe for each.

For the locked file, the developer follows the reference's pypdf pattern:

```python
from pypdf import PdfReader

try:
    reader = PdfReader("encrypted.pdf")
    if reader.is_encrypted:
        reader.decrypt("password")
except Exception as e:
    print(f"Failed to decrypt: {e}")
```

`PdfReader` opens the document, and `reader.is_encrypted` decides whether the next line runs. The real password goes where the example has `"password"`. Because both the opening and the decryption sit inside the `try` block, an exception from either step prints "Failed to decrypt" followed by the error.

The damaged file goes to qpdf, a command-line tool that the reference uses for repair. The `--check` command comes first and the `--replace-input` command second:

```bash
qpdf --check corrupted.pdf
qpdf --replace-input corrupted.pdf
```

The developer can also look up both tools in the reference's license list. It places pypdf under the BSD License, which it also gives for reportlab. The other Python libraries there have different terms: pdfplumber is under the MIT License and pypdfium2 under the Apache/BSD License. For qpdf, the list gives the Apache License. Neither tool in this example is the list's single GPL-licensed entry, which is poppler-utils under the GPL-2 License.